**Claude apps gateway on k8s: where do I terminate TLS, and which paths do the probes hit?**

Terminate TLS at the Ingress. Then set `listen.public_url` in `gateway.yaml`, the Claude apps gateway's config file, to the Ingress hostname.

The two Kubernetes probes use different endpoints, so take care not to swap them:

- Readiness probe: `GET /readyz`
- Liveness probe: `GET /healthz`

Both requests go to the gateway container, which listens on `listen.port`. That port defaults to `8080` unless you change it in the config.